`claude plugin eval` and `claude plugin eval init` make real model calls. Every eval run, every grader scored by a judge model, and the `init` session use the same authentication and model provider as your normal Claude Code sessions. Those calls count against your plan's usage limits or appear on your API bill. When the command reports a cost, the figure is a list-price estimate of the calls it made.